**How to model five Claude Managed Agents session types in a client**

A client for the beta Sessions API of Claude Managed Agents meets types that have variants, fields that may be missing and strings with limits. These steps cover five such cases.

1. **Branch on `type` for workflow permission.** `BetaManagedAgentsSessionMultiagentWorkflows` reports whether the agent can start workflow runs. A value of `"enabled"` marks `BetaManagedAgentsSessionMultiagentWorkflowsEnabled`. A value of `"disabled"` marks `BetaManagedAgentsMultiagentWorkflowsDisabled`, and in that case the agent cannot start them.

2. **Accept two kinds of start event preview.** A `BetaManagedAgentsStartEventPreview` is a `BetaManagedAgentsAgentMessagePreview` or a `BetaManagedAgentsAgentThinkingPreview`.

3. **Allow three states for `list_cost`.** This field belongs to `BetaManagedAgentsSessionUsage`, the object that totals a session's usage. It can be a `BetaMonetaryAmount`, it can be null, or it can be missing, since it is absent until cost tracking is available for the session. When it holds an amount, that amount is the session's cumulative cost over all turns at public list rates.

4. **Treat `server_tool_use` the same way.** It sits in the same usage object and is a `BetaManagedAgentsServerToolUsage` or null. It accumulates server-executed tool usage over all turns and does not appear until server-tool tracking is available for the session.

5. **Limit system content to non-empty text.** `BetaManagedAgentsSystemContentBlock` is the content block of a mid-conversation system message, and it holds only text. It needs `type: "text"` and a `text` string with `minLength: 1`.

```json
{ "type": "text", "text": "Use the updated instructions." }
```